Why does the grader's heartbeat say nothing about which rubric criteria are passing? In Claude Managed Agents (beta), the grader's internal reasoning is opaque. A `span.outcome_evaluation_ongoing` event contains `id`, `outcome_id`, `iteration` and `processed_at`, and its only message is that the grader is working. Written feedback on the agent's artifact, for example "All 12 criteria met: ...", comes when the evaluation cycle closes. A client reads it from the `span.outcome_evaluation_end` event, in the field named `explanation`.